**I'm drafting my first Phase 2 protocol with the NIH/FDA template from Anthropic's clinical-trial-protocol skill. Who decides how bad an adverse event is, and can I just pick whatever scale I like?**

The study clinician assesses every adverse event, using a grading system that the protocol itself defines, and your protocol has to describe the method for grading severity. The NIH/FDA Phase 2 and 3 template points out that many toxicity tables are available and can be adapted to various study designs, so an existing table is an option. The choice is not meant to be yours alone, though: the template says the toxicity table or severity scale should be selected in consultation with the study Medical Monitor.